**The end-customer ZDR deadline and its one exception**

The deadline for Claude Platform's end-customer eligibility steps is the moment you offer zero data retention (ZDR) to an end customer, one of your own customers, on a covered model: the steps must be finished beforehand. One exception exists. Anthropic may have given you a later date for a specific model, and then that date governs that model. Acceptance of the **Platform Zero Data Retention terms** might still be required ahead of the later date.